**Is there an official way to control Resolume Arena from Claude by just typing what I want, and will it work with the version I already have?**

Yes. The Resolume Arena MCP Server is the official Resolume MCP server, the piece that connects AI assistants to Arena. It is listed as a plugin in the Claude marketplace on claude.com, where the listing has an "Add to Claude" link. Through it, an AI assistant can control Resolume Arena in real time, taking its instructions from you in natural language.

Whether your current install works depends on its version number. The server requires Resolume Arena 7.26 or later, written on the listing as "Resolume Arena 7.26+". If your copy of Arena is older than 7.26, it does not meet that requirement, so check your version before adding the plugin.